**Contact customers, then unlink them in the Console**

Every customer of a Linked billing (beta) app has to link again once the app's billing account is archived, and the person who does it must hold the Admin or Billing role at that customer. Settling on a time with them comes ahead of any change. Step one is then to unlink each customer through the Claude Console. A script calling the unlink endpoint won't work, since that endpoint depends on the archived operator service account.